Sending identical usage counts twice is prevented by a small file of hashes named `telemetry-state.json`, stored in a plugin's own data folder. That file is the only one written by the telemetry of Code Modernization, the Claude Code plugin for legacy code. Delivery of the counts is left to Claude Code's telemetry channel: the plugin adds no identifier and opens no network connection itself, and Anthropic receives nothing if Claude Code's telemetry has been switched off.